**Requiring a plugin from an organization's GitHub marketplace in Claude Code**

To force-enable `code-formatter` from a plugin catalog in the repository `your-org/your-marketplace`, an administrator first looks up the `name` in that catalog's `marketplace.json`, here `your-marketplace`. That name becomes the key of the marketplace entry and the part after `@` in the plugin identifier. The nested `source` field declares the type. The Claude Code managed settings keys that hold these values are `extraKnownMarketplaces` and `enabledPlugins`:

```json
{"extraKnownMarketplaces": {"your-marketplace": {"source": {"source": "github", "repo": "your-org/your-marketplace"}, "autoUpdate": true}}, "enabledPlugins": {"code-formatter@your-marketplace": true}}
```